**Q: I want to compare a lot of speed tweaks on our Claude API workload, but nothing has run yet. How can I put a price on that up front?**

Start from token counts you already have, taken from your logs or your code, and look up the current Claude model lineup and pricing first. That gives a range for the measured latency search, meaning a staged comparison of many changes on your eval. Present the range as an estimate, since nothing behind it has been measured on the eval yet.

The number gets firmer after the baseline run, in which your current setup runs alone, twice, side by side over the same tasks. From then on, price the baseline from its measured cost per request.